A CTO choosing a default model for company-wide code changes asks her staff to find out what a senior engineering leader at a comparable company picked, and on what grounds.

Anthropic's case study on Spotify quotes Niklas Gustavsson, Chief Architect and VP of Engineering at Spotify: "Claude has consistently delivered the strongest performance for large-scale code transformation work, which is why it has become our model of choice over the past six months."

He also named the version: "As we raise the bar again, we've adopted Sonnet 4.5 as our new default, because it currently leads on the metrics that matter for fleet-wide engineering at scale." Fleet-wide here means changes applied across many repositories at once.

Her staff note that this is Gustavsson's assessment of Sonnet 4.5 as things stood when the case study was written.